**Claude Code doesn't remember trust for your home directory**

Accepting the workspace trust dialog in your home directory is never stored by Claude Code, so a later background session there can still be refused when the dialog can't be shown. You have two options. Launch the command from a terminal sitting in your home directory so Claude Code can ask again, or move to a project directory and start the session there. The message for this case is `The home directory is trusted one session at a time`.